Priya, newly hired at a small software agency, inherits a Zoom integration whose calls keep failing at odd moments. The code handles three different credentials, and she cannot tell which one does what. The partner-built Zoom plugin in Anthropic's knowledge-work-plugins GitHub repository covers this in its oauth skill, through a reference called "Token Lifecycle" that explains how Zoom OAuth tokens are created, expire, refresh and revoke. The reference calls this understanding critical for building reliable integrations.

It describes three token types. The access token authenticates API requests. The refresh token obtains new access tokens without the user authorizing again. The authorization code is a temporary code that is exchanged for an access token. The file sits at `partner-built/zoom-plugin/skills/oauth/concepts/token-lifecycle.md`, and with it Priya can match each stored credential to its purpose and lifetime.